A sales trainer needs an interactive pricing exercise before a session that starts soon, and he is curious why the instructions Claude follows put showing the result ahead of checking it. Anthropic's web-artifacts-builder skill, used for complex claude.ai artifacts built with React, Tailwind CSS and shadcn/ui, tells Claude in general to avoid testing an artifact upfront. Its stated reason is that testing adds latency between the request and the moment the finished artifact can be seen. The skill directs Claude to present the artifact first and test later, under either of two conditions: the user requests it, or issues arise. The trainer therefore gets the bundled file to look at sooner. Should a calculation misbehave when he tries it, that is the kind of issue after which web-artifacts-builder has Claude test.